**`/api/ds/query` fields for Prometheus, Loki, SQL, Tempo and Graphite**

Grafana's `POST /api/ds/query` expects different query fields per datasource type, as the grafana-api skill reference in Anthropic's claude-tag-plugins repository lists. Prometheus uses `expr` (PromQL), with `instant: true` for a point in time or `range: true` for a range. Loki uses `expr` (LogQL), a `queryType` of `range` or `instant`, and `maxLines`. Postgres, MySQL and MSSQL use `rawSql` with a `format` of `table` or `time_series`. Tempo uses `query` (TraceQL) and `queryType`, and Graphite uses `target`.